**`Unrecognized key(s) in object: 'forward_user_identity'`**

The Claude apps gateway exits at startup with this error when `forward_user_identity`, the option that sends developer identity to a proxy you run, is set on an Amazon Bedrock upstream in `gateway.yaml`. If your proxy sits in front of Bedrock, list it as a `provider: anthropic` upstream instead, with `base_url` pointing at the proxy, and set the option there. The gateway sends that upstream the Anthropic Messages format, so the proxy has to translate requests for Bedrock.